**I'm new to this plugin and trying to work out what it actually adds. What kind of data does Claude get from Phoenix by HG Insights, and what is that data good for?**

According to its listing in the Claude marketplace, Phoenix by HG Insights gives Claude access to business-to-business (B2B) data of two kinds: technographic and firmographic. Technographic data concerns the technologies that companies use, and firmographic data describes the companies themselves. The listing says this access enables analysis in three areas: technology adoption, competitive intelligence and market insights. Two of the plugin's tools are named after these data types, `company_technographic` and `company_firmographic`.